To hold down spending, the developer of a data-analysis agent on Claude Fable 5.1 shrinks the conversation into a summary after every few steps. He assumes that resending a long history is always expensive.

The price of reading from the prompt cache is worth checking first. On Claude Fable 5.1, cache reads cost $0.25 USD per million tokens, which is 2.5 percent of that model's input price. At that rate, reading 200,000 cached tokens costs $0.05. The figure belongs to Claude Fable 5.1; the price of a cache read differs by model.

Compaction, the shortening of a long history, can be the wrong trade-off between cost and intelligence when it is done early to save money. He should experiment with later compaction points, running the same analyses at several thresholds and comparing cost and answer quality.